**Collecting the text Claude placed inside XML tags**

After Claude has written its JSON inside named XML tags, the calling code needs each tagged piece as a separate string. A regular expression handles this: `re.findall` with the pattern `<{tag}>(.+?)</{tag}>` and the `re.DOTALL` flag gathers all matches into a list. The Claude Cookbook's March 3, 2024 recipe on JSON mode packages that logic as a Python helper called `extract_between_tags`, which takes the tag name and the reply text:

```python
import re

def extract_between_tags(tag: str, string: str, strip: bool = False) -> list[str]:
    ext_list = re.findall(f"<{tag}>(.+?)</{tag}>", string, re.DOTALL)
    if strip:
        ext_list = [e.strip() for e in ext_list]
    return ext_list
```